**Q: If managed settings force-enable a Claude Code plugin, its hooks are tamper-proof, right?**

Not necessarily. Force-enabling through managed `enabledPlugins` lets the plugin's hooks run under `allowManagedHooksOnly`, but it doesn't protect them from edits. When Claude Code runs the plugin from a copy in the developer's `~/.claude/plugins` directory, that developer can edit its hooks. Plugins that come from a remote marketplace run from that copy, so they are open to such edits.

Two setups make a hook harder to change. You can move it into the managed settings where `allowManagedHooksOnly` is set, or keep it in the plugin and have Claude Code run the plugin from a marketplace directory that only an administrator can write to.